A museum's digital team has two jobs on the board. The first is writing short captions for thousands of catalog entries in a fixed data format. The second is a research helper that keeps its state, runs tools, and lives on servers the museum does not have to operate.

These map to two Anthropic surfaces. Captions belong on the Messages API, the primary surface for single requests, streaming chat, tool use, batch processing, prompt caching, structured outputs and custom agent loops. Batch processing and structured outputs match the caption work.

The research helper fits Claude Managed Agents, which is in beta. It is an Anthropic-hosted surface for server-managed stateful agents, with Anthropic-hosted tool execution, persistent agent configs and a sandbox per session. Should the team prefer to write its own agent loop, that work goes on the Messages API. The `claude-api` Agent Skill gives Claude reference material for both.